**Header or body? User profile ID, Claude, Amazon Bedrock.**

Body. Send the ID in a top-level field named `user_profile_id`. Amazon Bedrock doesn't read the `anthropic-user-profile-id` header at all, so a request that has the ID only there isn't attributed to your end customer.

This mistake is easy to miss, because you can't count on Bedrock returning an error for it. Check what your code actually puts in the request body instead of waiting for a failure. One placement differs: if you call `Converse`, the field goes inside the body's `additionalModelRequestFields` object. Also avoid the SDK client for the Claude API on Bedrock, since it sends the ID in the header.